**Opening websites already signed in inside the built-in browser**

Users who are signed in to websites in Chrome, Edge, Brave, or Firefox (only Firefox on Windows) can bring those cookies into the built-in browser of Claude Desktop on third-party (3P). The sites then open signed in, and Claude can work on them as that user. This option is off by default, exists from version 20.12914.0, and isn't offered to organizations that the Enterprise Admin Console manages. Other organizations allow it by setting `builtinBrowserDataImportEnabled` to `true` alongside the key that enables the browser:

```json
{ "builtinBrowserEnabled": true, "builtinBrowserDataImportEnabled": true }
```